For finding a constituent or an event by name in Blackbaud data, Claude users have the tools `search_for_constituent_by_name` and `search_for_event_by_name`. For details on a constituent, an event or a gift, the matching tool names are `get_constituent_details`, `get_event_details` and `get_gift_details`. A sixth tool, `generate_content`, completes the set. All six belong to the Blackbaud plugin listed in the Claude marketplace on claude.com.